**Where does the canva-creator skill come from, and is there a list of the ways it can go wrong?**

The canva-creator skill belongs to Anthropic's small-business plugin, which is published in the anthropics/knowledge-work-plugins repository on GitHub. Its known pitfalls are collected in a reference file at `small-business/skills/canva-creator/reference/gotchas.md`, described as "Common failure modes for the canva-creator skill." Each entry names a mistake, explains why it matters, and sets a bad example beside a good one. Topics include generating a Canva design for an email row, generating designs without an API budget, skipping calendar approval, using templates with more image slots than available photos, and trusting a `status: success` result without looking at the rendered design.